**Once I block a label, those files become completely invisible to Claude, right?**

No, some traces can remain. With sensitivity label blocking (beta, Enterprise plans), a Microsoft 365 connector search of SharePoint, OneDrive, or a whole mailbox leaves out files and emails with a blocked Microsoft Purview label only when Microsoft's search index holds that label. Until it does, a search can still return a blocked file's name, or a blocked email's subject, sender, recipients, and date.

Folder listings work differently. When Claude lists a SharePoint or OneDrive folder, files with a blocked label still appear by name. Claude can see that they exist, but it can't open them.